A travel-planning assistant runs on Claude Haiku 4.5, and its developer wants long itinerary chats condensed automatically so they survive past the model's size limit. Before planning the work, he needs to know whether his current model can do it.

The matching Claude API feature is server-side compaction, which summarizes earlier parts of a conversation on the server so it can continue beyond the context window limit. Its availability has two conditions worth noting. First, the supported models are Claude 4.6 and later, plus Claude Mythos Preview. Second, the feature is in beta. Claude Haiku 4.5 falls outside that list, so using compaction means moving the assistant to a Claude 4.6 or later model, or to Claude Mythos Preview, and accepting beta status there.